**I always assumed a Haiku model could only summarize a financial PDF loosely and that real comparison tables needed Opus. Am I wrong about that?**

The sample output of the Claude Cookbook recipe "Using Haiku as a sub-agent" (published March 13, 2024) shows otherwise. The recipe converts Apple's table-heavy earnings PDFs to images, and Claude Haiku 5.5 sub-agents turn them into Markdown tables that set the current quarter against the prior-year quarter, with $ Change and % Change columns:

```
| Segment | Q2 FY2023 | Q2 FY2022 | $ Change | % Change |
|---|---|---|---|---|
| **Americas** | $37,784 million | $40,882 million | $(3,098) million | (7.6%) |
```

The Q2 FY2023 extraction also includes six-month year-to-date tables in the same layout.